For detail on a Zoom Meeting SDK integration in a macOS app, the partner-built Zoom plugin spreads its guidance over nine files. `macos.md` comes first. Two concept files explain the lifecycle workflow and the architecture, `examples/join-start-pattern.md` gives a join/start example, and `scenarios/high-level-scenarios.md` holds high-level scenarios. Three reference files cover the macOS reference map, environment variables, and versioning and compatibility, while `troubleshooting/common-issues.md` closes the list. The skill that links to all nine in this order is zoom-meeting-sdk-macos.